Hundreds of varieties share a single page in a seed supplier's catalogue, and an allotment society's ordering agent needs only the order form near the bottom. Returning the whole page on each look buries the few controls that matter.

The `read_page` member of the browser use tool (`browser_toolset_20260801`) returns elements labelled with references, tags that Claude can use as targets later:

```text
link "Documentation" [ref_1]
textbox "Search docs" [ref_3]
link "Pricing" [ref_5]
```

On a large page, the read can be narrowed to a focused subtree in two ways. One is the interactive filter. The other passes the reference of a container, such as the form, as the `ref` parameter:

```json
{ "filter": "interactive" }
{ "ref": "ref_12" }
```

The application's executor performs the read and assigns the references; Anthropic runs nothing in the browser.